Standalone organizations, in the Compliance API, are Claude Console organizations that have no parent organization. A parent organization is the top-level container that centralizes identity in a Claude Enterprise tenant, so an organization lacking one is not part of any such tenant. It authenticates with Admin API keys, passed in the `x-api-key` header on requests to `https://api.anthropic.com`.